**Finding the bad line in a mod's shader file**

A backdrop in the Claude Desktop Code tab can fall back to its plain `Svg` picture because the mod's shader file, the code that computes each pixel's color on the GPU, violates a shader rule. You don't have to hunt for the violation by reading the whole file. After ruling out reduced motion, which blocks all shaders, open a shell and point the Claude Code CLI's validator at the folder that holds the mod, then correct whichever line it reports. The command is `claude plugin validate`, here run from `~/.claude/skills/` against a mod called `glow`:

```bash
claude plugin validate ./glow
```